Difficulty decides which Claude model handles each step of document creation at Box. Generating the file is often given to Opus, the more capable model, while reading the user's request, finding relevant source files in Box and gathering context typically fall to Sonnet. Anthropic's case study, which gives no version numbers for either model, describes this split as the way work is routed inside Box's AI agent, the Box Agent.